**Logging in to Claude Code with API billing**

*New here. My team pays for Claude through Anthropic Console, so usage is billed as API usage. What do I type to sign Claude Code in that way from the command line?*

Add the `--console` flag to the login command:

```
claude auth login --console
```

The flag authenticates with Anthropic Console, which is the API billing route. It was added to `claude auth login` in Claude Code 2.1.79, released on March 18, 2026, so you need that version or a later one. To find out which version is on your machine, run `claude --version` before you try it.